An account manager at a marketing agency uses Claude on the company's Team plan. He wants an outside photographer to read a chat about a campaign brief, but he finds that he can share it only with coworkers, and he asks the agency's administrator whether something is broken.

Nothing is broken. On Claude's Team and Enterprise plans, users can't share chats publicly. The default limits sharing to other members of the same organization, which is why only coworkers are within reach. There is a way to include the photographer: an admin can allow users to invite specific people outside the organization. Once the administrator has allowed that, the account manager can invite the photographer as a specific person. Public sharing of the chat remains unavailable on either plan.